Sofia loops over her group's subsidiaries to check demand for one integration, using a `read:org_audit` key created for all of the parent organization's linked organizations. Two rows fail: one with a 400, one with a 404. The first row, she notices, holds the subsidiary's name typed by hand.

On the Get Connector Request endpoint, `GET /v1/organizations/connector_requests/{directory_connector_id}`, the `organization_id` query parameter must be an organization's UUID or its `org_`-prefixed ID. A value that is neither, such as a typed name, returns a 400. A well-formed ID returns a 404 when that organization is not a child of the key's parent, or when the Connectors API is not available there, as with HIPAA readiness enabled.

The 404 could also mean no current member asked for the connector. The Connectors API is in beta, Claude Enterprise only, and requires `anthropic-beta: ce-connectors-2026-09-16`.